JSON-RPC error `-32602` (Invalid params) is the required answer to bad task lookups in SEP-1686, the Model Context Protocol Tasks proposal created 2025-10-20 for the experimental feature of the `2025-11-25` specification. The receiver, which is the side holding the task, MUST return it for an invalid or nonexistent `taskId` in `tasks/get`, `tasks/list` or `tasks/result`. The same code applies to an invalid or nonexistent pagination cursor in `tasks/list`.

```json
{
  "jsonrpc": "2.0",
  "id": 70,
  "error": {
    "code": -32602,
    "message": "Failed to retrieve task: Task not found"
  }
}
```